**Need a copy-paste starting point: Python SDK, Opus 5.6, thinking enabled, print only the answer.**

This script uses the Anthropic Python SDK and the Messages API:

```python
import anthropic

client = anthropic.Anthropic()

prompt = "A $120 jacket is 25% off. What is the sale price?"

response = client.messages.create(
    model="claude-opus-5-6",
    max_tokens=16000,
    thinking={"type": "adaptive"},
    messages=[{"role": "user", "content": prompt}],
)

for block in response.content:
    if block.type == "text":
        print(block.text)
```

`thinking={"type": "adaptive"}` lets Claude Opus 5.6 decide how much to reason before it answers. The loop checks each block's type because the first block isn't always the answer: a thinking block may come before it. Only `text` blocks get printed. The `max_tokens` value of 16000 covers the reasoning and the answer together, because thinking counts toward that limit.